**A file mention that attaches nothing**

Omar is testing an accessibility-review plugin for Claude Code. His test request reads "Review @index.html", and he expected the page's contents to arrive with the message. They never did.

In eval cases run by `claude plugin eval` (Claude Code v2.1.269 or later), Claude gets the body of `prompt.md` exactly as it was written. An `@path` mention stays as literal text and is not expanded into a file attachment. If Claude needs to read a file, the case must grant a tool for it through `allowed_tools` in the frontmatter:

```markdown
---
allowed_tools: [Read, Glob, Grep, Skill]
---
```

Granting the tool covers only part of Omar's problem. Each run starts in an empty working directory, so he must also set up the workspace first so that the file is there, or put the HTML directly in the prompt.